**How to take a Zoom Video SDK macOS app from token to cleanup**

The partner-built Zoom plugin for Claude, published in the anthropics/knowledge-work-plugins repository, includes a macOS Video SDK skill that describes a primary implementation path. The steps below follow its order, and two cautions from the same skill come after them.

1. **Get a token from the backend.** The path opens on the server side, where the backend issues a Video SDK token that is short-lived.
2. **Initialize in the app.** The macOS app starts up the SDK and sets up the event/delegate bridge.
3. **Enter the session.** Once initialized, the app joins the session and activates its media controls.
4. **Connect events to the interface.** Participant events and media events are mapped by the app to desktop windows and views.
5. **Close down safely.** The app takes care of leaving, of shutdown and of resource cleanup, and the skill asks that all three be handled safely.

Only the first step is the backend's job. Steps two through five, from initialization to cleanup, are carried out by the macOS app.

**Caution on session state.** The skill advises that session state management at the app level be kept explicit. It lists this as an important note for the app in general and does not attach it to any single numbered step.

**Caution on prompts.** The skill's other important note is about checking the app. Entitlement prompts and privacy prompts should be validated, and the skill says to do that validation on clean machines.